The create response for a Claude API user profile (`POST /v1/user_profiles`) includes fields that the request left unset. In an example that sends only `access_type`, `reference_id` and `country`, the values of `name`, `entity_type`, `onboarded_at`, `account_status`, `name_hash` and `email_hash` are `null`. That response also shows an empty `metadata` object and the fields that Anthropic sets itself. Abridged:

```json
{
  "type": "user_profile",
  "id": "uprof_011CZkZCu8hGbp5mYRQgUmz9",
  "name": null,
  "access_type": "passthrough",
  "external_user_details": {
    "reference_id": "cust-8f2a1c",
    "onboarded_at": null,
    "account_status": null,
    "entity_type": null,
    "country": "US",
    "name_hash": null,
    "email_hash": null
  },
  "metadata": {},
  "programs": {
    "cyber": null
  },
  "enforcement_status": "unrestricted",
  "enforcement_actions": []
}
```